# Code review: the listener frontend in the email-agent demo

This review covers the two TypeScript components that the listeners design of the email-agent demo (anthropics/claude-agent-sdk-demos) gives the frontend. Listeners are backend scripts that react to email events.

**How notifications arrive.** On the server, `EmailSyncService` pushes each notification to all connected WebSocket clients:

```typescript
for (const client of this.clients) {
  client.send(JSON.stringify(notification));
}
```

The loop in `broadcastNotification` selects no recipient, so every connected client gets the same message. That message has `type: "listener_notification"` together with `listenerId`, `listenerName`, `priority`, `message` and `timestamp`. It may also have an `email` object holding `id`, `from` and `subject`.

**`client/components/ListenerNotification.tsx`.** The component maps the three allowed priorities to colors:

```typescript
const priorityColors = {
  low: "bg-gray-100 border-gray-300",
  normal: "bg-blue-100 border-blue-300",
  high: "bg-red-100 border-red-300"
};
```

It displays the listener name, the message, and the timestamp converted with `toLocaleTimeString()`. The optional `email` object is part of the props but is not rendered.

**`client/components/ListenersPanel.tsx`.** The panel lists each listener's name, its description when there is one, and a button labelled Enabled or Disabled. A click runs this function:

```typescript
const toggleListener = (id: string) => {
  const newEnabled = !enabledMap[id];
  setEnabledMap({ ...enabledMap, [id]: newEnabled });

  ws.send(JSON.stringify({
    type: "listener_toggle",
    listenerId: id,
    enabled: newEnabled
  }));
};
```

The payload matches the client-to-server `listener_toggle` message, which needs a string `listenerId` and a boolean `enabled`. One detail deserves attention: the button label comes from `listener.enabled`, while the value sent comes from the local `enabledMap` state. That map starts as an empty object, so the first click on any listener sends `enabled: true`.